Local Claude Cowork sessions run code in an isolated virtual machine on the user's computer, and activity inside that VM can be reported to a security team's existing console. To get this, an admin runs the organization's endpoint detection and response (EDR) sensor inside the VM. Cloud sessions, which run on Anthropic's infrastructure, aren't covered. For Team and Enterprise organizations that show Chat and Cowork as separate options, running the EDR sensor this way is a beta capability on macOS and Windows.